**Automating the Claude half of the setup**

*We already create the KMS key from a script. I was told the rest, registering it and linking it to a workspace, is manual clicking in the Claude Console. True?*

That's not right. On Claude Platform on AWS, adding and attaching a key for customer-managed encryption keys (CMEK) can both be scripted instead of done in the Console. Use the endpoints listed in the platform's IAM actions documentation.

The order doesn't change: create the AWS KMS key with its policy, take its ARN, add the key, then attach it to a workspace. Be careful with the final step in automation. Attaching can't be undone, and it turns on Access Transparency for the workspace if it's off, which you can't reverse.